An esports league's developer writes a bracket-commentary feature and packs everything into the call that starts a run: the model, the commentator's instructions and the tool list. For the grand final she also wants livelier instructions, that one time only.

In Managed Agents, which is in beta on Claude Platform, `sessions.create()` is the wrong place for top-level `model`, `system` or `tools`. Those are fields of `agents.create()`, alongside `mcp_servers` and `skills`. The agent is the persisted configuration, and a session is a run that points at it. In the Python SDK:

```python
# Setup, once
agent = client.beta.agents.create(model=..., system=..., tools=...)

# Each match (only the agent field shown)
session = client.beta.sessions.create(agent=agent.id)
```

The grand final needs neither a second agent nor top-level fields. Different values for a single session are supplied by overriding the agent configuration for that session.